**Why would deleting a plugin need an encryption key?**

*I called `DELETE /v1/organizations/plugins/{plugin_id}` in the Claude Enterprise Plugins API and got `400 cmek_key_disabled`. I'm removing data, not reading it. Is the plugin gone or not?*

The plugin has not been deleted. This response can occur when the plugin is in the library marketplace, the marketplace that your organization's first upload creates, and your customer-managed encryption key is unavailable. Before such a plugin can be deleted, its skills must be withdrawn from claude.ai, and that withdrawal needs the key. Without the key, the delete can fail with `400 cmek_key_disabled` and leave the plugin in place. Restore the key, then send the delete request again.